A moving company's inventory assistant ends the chat whenever Claude's input for the `save_inventory` tool fails validation, forcing the customer to start over. The developer would like Claude to try again.

The tool streams with `eager_input_streaming: true`, and the app runs a manual Python loop against the Claude API. After `get_final_message()` it holds the `tool_use` block, as a TypeScript loop does after `finalMessage()` and as a raw SSE client does. It can skip the tool and return the raw text as an error result:

```json
{
  "type": "tool_result",
  "tool_use_id": "toolu_01...",
  "is_error": true,
  "content": "{\"INVALID_JSON\": \"<the unparseable input you received>\"}"
}
```

The `content` wrapper is produced by a JSON library, for example `json.dumps({"INVALID_JSON": raw})`, and never by string concatenation. Serializing escapes any quotes in the bad input, such as the inch mark in `55" television`.